**Where does my API key go when I deploy an agent?**

*First time hosting the Claude Agent SDK. Must the Anthropic key sit inside the container?*

Not necessarily. The SDK runs each session in a `claude` CLI subprocess, and that subprocess reads `ANTHROPIC_API_KEY` from its environment. You have two ways to handle this when hosting.

The first is to supply `ANTHROPIC_API_KEY` from your secret manager, so the value reaches the environment at deployment. The second keeps the key out of the container: set `ANTHROPIC_BASE_URL` to the address of a proxy you run, and model calls are routed through it. The proxy injects the key outside the container, after the request has left it.